**Which managed agent primitive answers which question**

Four questions come up, in order, when Anthropic runs an agent loop for you through managed agents on Claude Platform. Who does the work, with which model, system prompt and toolset? That reusable persona is the Agent. Where does it run, in the cloud or self-hosted, and with what networking? The Environment settles this. What counts as one run, the unit of work? One agent running once in one environment is a Session. How do actions, tool calls, results and replies travel in and out? They move as Events.